The cleanup job at a real-estate listing writer treats every stale value alike: it sends `null`. It now fails with a `400` on some agency records, and the developer wants to know how to remove data properly.

Those records are Claude Platform user profiles, one per end customer, and `POST /v1/user_profiles/{id}` handles removal differently for two fields. Values in `external_user_details` can be replaced but not cleared, because the API rejects `null` there with a `400`. The job should send a new value or leave the field out.

A key in `metadata` can be deleted, and an empty string is the way to do it:

```json
{"metadata": {"spring_promo": "", "office": "north"}}
```

This body deletes `spring_promo` and overwrites `office`. Keys that the request omits stay as they are.